**Our team wants an agent that researches a market for an afternoon and hands back a finished slide deck. Which Claude model is aimed at that sort of job?**

That description matches Claude Fable 5.2, model ID `claude-fable-5-2`. Anthropic built it for demanding reasoning and for long-horizon agentic work, meaning tasks where an agent keeps working through many steps over a long stretch. Its typical uses cover each part of your plan: agent sessions that run for hours, deep research done in multiple steps, and analysis that continues all the way to a completed deliverable. The deliverable can be a deck, as in your case, or a document or a spreadsheet. On the Claude API, select it by the ID `claude-fable-5-2`.